**Skills compared with output styles in Claude Code**

A skill in Claude Code holds instructions for one kind of task, for example a release checklist or a review procedure. Claude loads it in only two situations: the user invokes it, or the task at hand matches it. Unrelated responses are therefore left alone. An output style works differently, since its instructions on role, tone, and format apply to every response in the session, which makes a skill the better choice for task-specific guidance.